**Q: `/background` refuses my session. I export an OAuth token in my shell. Related?**

It may well be. Claude Code 2.1.337 (December 4, 2026) changed both the ← key and the `/background` command to refuse a session when two conditions hold together: the session uses `CLAUDE_CODE_OAUTH_TOKEN` from your shell, and your saved login belongs to another organization.

The refusal therefore depends on a mismatch of organizations, and the presence of the token is only half of the condition. Compare the organization behind the token in your shell with the organization of the login that Claude Code has saved. Pressing ← instead of typing `/background` makes no difference, since the release applied the same rule to both.